**Limiting a Claude Tag network rule to `/docs`**

Covering only `/docs` and the paths under `/docs/` takes the RE2 expression `^/docs(/|$)`. Its group `(/|$)` requires either a slash or the end of the path after `/docs`, and its leading caret stops it from matching in the middle of a path, which an unanchored pattern could do. This value appears in the sample Create Bundle Domain response for Claude Tag (Claude API, beta). The field that carries it, inside `match`, is `path_patterns`, which applies to all paths when left null.